**The sender already appears in our matter log. New matter or not?**

The `/demand-received` skill in the claude-for-legal litigation-legal plugin answers according to the status of the existing matter. A direct match, meaning a logged matter with the same counterparty, that is still active gets flagged as almost certainly the same matter. Claude recommends adding the letter to it instead of opening a new one, and `related_matters` is updated if the letter is a tangent. If the matched matter is closed, Claude flags that the counterparty is back. The letter may be a new dispute, which calls for opening a new matter, or a resurrected one, which calls for reopening or amending. The user decides which.